On Monday morning, every pull request in Jonas's repository has a failing check titled **Default branch policy file cannot be used**, including ones that only touch test fixtures.

Claude Approvals, the GitHub check that reports outstanding approvers, is refusing the root policy file on the default branch. **Default branch policy file must be version 1** and **Default branch policy file is too large** point to that same file. **A policy file cannot be used** points to a directory's policy file on the default branch. The check's summary holds the messages.

Jonas fixes either kind in a new pull request from a branch of this repository, where **Policy files in this change** shows whether the new copy loads. That pull request's check fails like every other one, in observe mode or enforced. Where the branch requires the check, someone who can bypass the branch rules has to merge it.